A freelance translator named Idris comes back from three days away to a pile of client messages on his Mac. He would like help writing the answers, but he wants to be the one who sends them.

The Colibird plugin in the Claude marketplace fits that wish. Its listing says that its skills help Claude Code draft replies "for you to send." Claude Code prepares the draft, and Idris does the sending. The same skills help Claude Code read his Mail, Calendar, Teams, OneDrive, files and Office documents on a Mac or Windows PC.

For this to work, Idris needs the LMCP app, which the plugin requires. LMCP is the name of Colibird's connector, and the plugin's skills work through it. With the Colibird plugin and the LMCP app both in place, he can ask Claude Code for draft replies and then send them himself.